To clear a rush order, a machining crew kept a lathe running for hours that were never on the schedule, and the production planner is puzzled to see it listed as running more than all of its planned time. This can happen because availability is run time divided by planned production time, and unscheduled overtime can push run time past that denominator. The daily-production-report skill in Claude for Manufacturing tells Claude to report such a value and not clamp it to 100%. The skill's example is an availability of 118%, which it treats as a finding about the schedule definition. Silently capping the figure would hide two things the planner needs to see: the overtime itself and the definitional problem.